`REPL` is the Claude Code tool, listed among the TypeScript Agent SDK's tools, that runs the JavaScript Claude writes in Code Mode. The name has been used before: through Claude Code v2.1.274, putting `CLAUDE_CODE_REPL=1` in the Agent SDK's `env` option turned on an earlier experimental tool that was also called `REPL`.